**Worked example: the ten most-invoked plugins in March 2026**

An administrator wants a ranking of the organization's plugins for one month. The Claude API's beta endpoint for plugin usage produces it in one request, made with a `read:analytics` key:

```http
GET /v1/organizations/analytics/plugins?starting_date=2026-03-01&ending_date=2026-04-01&order_by=invocation_count&limit=10
```

*The dates.* `ending_date` is exclusive, so April 1 is the value that makes March 31 the last day counted. It works only together with `starting_date`, may be at most 366 days after it, and cannot be later than today. Had it been omitted, the range would have run to today, a date resolved once at the first page and kept for the remaining pages.

*The sort.* `invocation_count` is a metric, so the direction defaults to `desc` and the busiest plugins come first. Adding `order=asc` would put the least-invoked ones on top. Ranking by `install_count` or `distinct_user_count` works the same way. With no `order_by`, the sort field is `plugin_name`, ascending, and an unsupported field returns 400.

*The page size.* `limit=10` falls within the allowed 1 to 1000, and the default would be 100. Ranks beyond ten are reached by passing the response's `next_page` cursor as `page`.

*The numbers.* Over a range, addable counters are summed across days, whereas distinct counts are never summed where that could double-count. For this endpoint, `distinct_user_count` and `install_count` are recomputed as exact distinct counts over the window.

*One row to set aside.* If `third-party` appears in the ten, it is not a plugin. It pools activity for which the reporting client gave no plugin name, from any surface, and that can include use of the organization's own plugins that also have named rows.